To choose whose Plugin installation setting gets deleted in a Claude Enterprise organization, put the choice in the last segment of the URL. The word `organization` there points at the organization-wide setting, while a group ID beginning with `rbac_group_` points at one RBAC Group's own setting. Earlier in the path, an ID beginning with `plugin_` identifies the Plugin. These two values are the `target` and `plugin_id` path parameters of Remove Plugin Installation Setting, `DELETE /v1/organizations/plugins/{plugin_id}/installation_settings/{target}`, in the Claude API.